With ten minutes before a video call, an advisor named Fiona asks for a brief on a client's IRA and its private funds. She wants to know what will show up in the chat window and what she must open the file to see.

The alts-brief skill in Anthropic's Claude for Financial Advisors plugin sets the order. Claude writes the brief to a markdown file first. It is then told to open the chat reply with the brief's Executive Summary, the same two or three sentences that open the file. After that come two to four directions to go deeper, limited to ones this run can actually deliver; where no read of a platform returned positions, there are fewer, or none. The position table and the flags stay in the file, so Fiona opens it for those. The flags have their own heading there.